Claude Tag accepts follow-up requests on a chart from anyone in the Slack thread. After it posts a chart, such as one showing a channel's request volume by week, any participant in that thread can ask for a different cut of the same data. The follow-up does not have to come from the person who requested the original chart.